Claude Mythos 5.1 is the one Mythos model listed for SDK refusal retries on both Bedrock options. Mythos 5 is listed on Amazon Bedrock but not on Amazon Bedrock (bedrock-runtime), and Mythos 5.2 is the reverse. Neither Claude Platform on AWS nor Microsoft Foundry (hosted on Azure) names any Mythos model. The lists belong to client-side fallback, the beta SDK middleware that resends refused Messages API requests to other models.